**Moving work to the cloud does not add capacity**

If you are close to your account's rate limits after heavy use of Claude or Claude Code, starting the next task on cloud infrastructure will not give you a fresh pool to draw from. All Claude and Claude Code usage in one account is counted together. That includes Claude Code cloud sessions, whether you start them from claude.ai/code, the **Code** tab in the Claude mobile app, the Desktop app, or `claude --cloud` in a terminal. Account for this shared limit before relying on cloud sessions for a workflow.